Customers seldom say "disappointed"; they write "took forever" and "never again." A narrow keyword list would therefore drop whole themes without notice, while extra matches cost little because theme extraction removes the noise. This reasoning is why the review-reputation skill in Anthropic's Small Business plugin searches email with a broad set of terms, including refund, cancel, broken, late, thank you, lifesaver and recommend. Claude keeps the subject line plus a sentence or two of the customer's wording for verbatim quotes.